Six hundred words were cut from the system prompt of an insurance-claims intake assistant built on the Claude API, and the cost per claim barely moved. The developer had assumed that a shorter prompt meant a cheaper run.

In an eval-driven search for lower cost, prompt cost follows the extra actions a prompt triggers rather than its length. One measured decomposition found that a single extra tool round (one more cycle of Claude calling a tool and reading the result) added roughly a third of the per-case cost. Longer but inert prompt text was nearly free, on the condition that it was cached.

The developer should first confirm that caching works by checking that `cache_read_input_tokens` is nonzero in responses. Next comes finding which instructions cause additional tool rounds. The one-third figure shows the shape to expect, and it needs re-measuring on the app's own eval.